**Host went to sleep, and now the runner says "runner record gone server-side"**

*So the machine hosting my Claude Code self-hosted runner slept overnight. When it woke up, the runner logged something about its record being gone and quit. I figured it would just rejoin by itself?*

It won't. A runner that can't reach Anthropic for longer than its lease, for example while its host sleeps, can be removed from the environment. When a removed runner reconnects, it exits. Its log can show a `[runner:fatal]` line containing `runner record gone server-side` or, after a longer outage, `poll auth failed`.

The runner doesn't register again by itself, so restart it, unless it's an on-demand runner, whose work order is single-use. Claude Code self-hosted environments, which run cloud sessions on runners inside your network, are in public beta on Team and Enterprise plans.